**Our trivia-game agent saved the answer key into its memory, and the key now sits in an old snapshot. Can I blank that snapshot but still see who wrote it?**

Yes. In Claude Managed Agents (beta), each change to a memory store is kept as a snapshot called a memory version, and RedactMemoryVersion clears the text from one of them:

```http
POST /v1/memory_stores/{memory_store_id}/memory_versions/{version_id}/redact
anthropic-version: 2026-10-21
anthropic-beta: agent-memory-2026-07-22
x-api-key: <key>
```

The actor and the timestamps are preserved, so the version still records who made the change and when. The call also works on an archived store. Memory store endpoints use the `agent-memory-2026-07-22` beta header, and adding `managed-agents-2026-04-01` to the same request returns a 400.